**Briefing for a budget owner: what tuning a Claude conversational agent saved in Anthropic's tests**

You asked what savings are plausible before funding this work. The closest published evidence is Anthropic's September 2026 testing on tau2-bench retail through the Claude API. It used the earlier models Claude Opus 5 and Claude Sonnet 5 at list prices. The two experiments are separate, so their percentages should not be added.

| Experiment | Cost per task (USD) | Pass rate |
| --- | --- | --- |
| Caching, Claude Sonnet 5 at default effort, 114 tasks | $0.223 to $0.062 (72% less) | 79.2% to 76.0% |
| `hillclimb` search, Claude Opus 5 at default effort to Claude Sonnet 5 at `low` with one cost-neutral prompt edit, 57 held-out tasks | $0.142 to $0.055 (61% less) | 76.0% to 74.3% |

**Caching.** The saving came from one cache breakpoint on the system prompt and one on the latest message. No cached run beat an uncached run. The gap was under 4 tasks, however, while identical cached runs ranged from 85 to 93 of 114 across days, so the sample was too small to measure any accuracy change.

**The search.** `hillclimb` is an evaluation-driven command in the Claude API skill, and it ran with caching already on. Its final result cleared the preset 2-point band by 0.14 of a task and missed its own 43-of-57 floor. Running it cost $179 USD for evaluations and $228 USD for its own tokens. Agent tokens for 10,000 monthly conversations went from about $1,350 to about $470 USD.

**Where the savings came from.** Effort and model choice delivered them, and prompt rewording brought no durable gain. On that workload, turn count and the cached prefix re-read each turn determined the cost.